**Our authorization server rejects `offline_access` as an unknown scope, but I never put it in `scopes`. Where is it coming from, and can I stop it?**

Claude Desktop on 3P (third-party deployments) adds it. In the `inferenceGatewayOidc` object, the boolean `appendOfflineAccess` defaults to `true`. In access-token mode it appends `offline_access` to your scopes so that the identity provider returns a refresh token, which allows silent refresh.

Your situation is the one case for switching it off: an authorization server that refuses `offline_access` as unknown. After you do, add the server's own refresh-token scope to `scopes`.

```json
"bearerTokenType": "access_token",
"appendOfflineAccess": false,
"scopes": "<api-scope> <refresh-token-scope>"
```

Everyone else should keep the default. `inferenceGatewayOidc` is deprecated in favor of `inferenceIdpOidc`, with no end date set.